When reading Anthropic's dollars-per-chart figures for agents on Claude Managed Agents, keep in mind that one billing item was left out, and that it was small: it raised the cost of the August 2026 runs of the Chartography chart-reading benchmark by under 1%. The excluded item is sandbox time, meaning the time the agent spent in the standard cloud sandbox.